# Postmortem: the credential that was nearly deleted

A platform team used the Claude Tag API, a beta for Claude Enterprise organizations, to add a credential to a Bundle. A Bundle groups instructions, repositories, plugins, credentials and domain entries.

**What happened.** The first request returned `503` with the code `create_outcome_unknown`, meaning the API couldn't confirm whether it had stored the credential. The engineer resent the request and received `409`:

```text
another credential of the bundle has the same allowed_hosts and path_prefixes
```

The code was `credential_already_exists`. Assuming that a stale credential stood in the way, the engineer copied the ID from `error.details.credential_id` and prepared to delete it. A reviewer stopped the change.

**Why the reviewer was right.** After a resent add request, the credential behind this error is usually the one that the first attempt created. The work was already complete, and nothing more had to be done.

**What would have differed without a resend.** Had the `409` arrived on a first attempt, the team would have needed to read the named credential before touching it. It might carry a secret that belongs to someone else, and such a secret can't be restored. Had the refused call been an update of another credential, that credential would still have held its previous hosts and paths.

**Action item.** The team's alerting now separates credential errors by status:

| Status | Codes |
|---|---|
| `409` | `credential_already_exists`, `credential_host_in_use` |
| `503` | `create_outcome_unknown` |
| `400` | all remaining credential codes |